**`continue`, `forkSession` and `enableFileCheckpointing` options**

`continue`, `forkSession` and `enableFileCheckpointing` are boolean options for `query()` in the TypeScript Agent SDK, and each defaults to `false`. `continue: true` continues the most recent conversation. `forkSession: true` takes effect when resuming with `resume`, and it forks to a new session ID instead of continuing the original session. `enableFileCheckpointing: true` enables file change tracking for rewinding.

```typescript
import { query } from "@anthropic-ai/claude-agent-sdk";

for await (const message of query({
  prompt: "Hello",
  options: { continue: true, enableFileCheckpointing: true },
})) {
  console.log(message);
}
```